**Getting ready-to-run `terraform` commands for an EFS bucket**

Two `terraform` commands, filled in with your own values, are shown to you when you set up a Google Cloud Storage bucket for Enterprise Frontier Safeguards (EFS, in beta) through the Claude Console. They run from the folder that holds `customer-bucket-setup-gcs.tf`, and that folder should be empty before the download. To obtain the file, choose **Terraform** and supply your Google Cloud project's ID. All of this happens in the Console's **Connect storage** dialog.